The legacy Usage and Cost API for Claude Console organizations reports usage with a lag. Data for a Claude API request typically appears within about 30 minutes after the request completes, and the delay can be longer. As a result, a time bucket (a fixed interval over which usage is aggregated) that ended in roughly the last 30 minutes can be incomplete or empty until its usage arrives.